When an administrator or owner starts a plugin marketplace synchronization in claude.ai, the Compliance API Activity Feed of the Claude Enterprise organization records `marketplace_updated`, the same event used for a changed default installation setting. Removing a marketplace and its plugins in claude.ai is logged as one `marketplace_deleted` event, with nothing for the individual plugins. At the other end of the lifecycle, the first upload brings the library marketplace into existence and emits `marketplace_created`.